The staff portal at a hospitality school is gaining a page that lists who belongs to each Claude group. Its developer reuses the key from an event-feed job and gets a 403 back:

```json
{
  "error": {
    "type": "permission_error",
    "message": "Missing required scopes. Got: ['read:compliance_activities'] Needed one of: ['read:compliance_user_data', 'read:org_audit']"
  }
}
```

Claude's Compliance API treats group members as user data. The read endpoints for chats, messages, files, artifacts, projects, sessions, organization users, user preferences and group members all accept either `read:compliance_user_data` or the read-only audit scope `read:org_audit`. `Got:` shows what the key carries, which is neither. Since scopes can't be added to an existing Compliance Access Key, the developer creates a new one in claude.ai with `read:compliance_user_data` selected and sends it in the `x-api-key` header.